After months of use, a consultant who deals with well over a hundred people wonders whether every one of them belongs in the file that Claude reads first. The memory-management skill in Anthropic's productivity plugin says they do not. It keeps `CLAUDE.md`, the working-memory file also called the hot cache, under about 100 lines, and it names this the "hot 30" rule. The file holds the top ~30 frequent contacts, the ~30 most common acronyms and terms, and active projects only. Its goal is to cover 90% of daily decoding needs while staying lean. The consultant's other contacts, rarer terms and finished projects live in the `memory/` directory, where `memory/glossary.md` can grow indefinitely and is searched when something is not in `CLAUDE.md`.